A ticketing company runs its seat-upgrade assistant on Claude Sonnet 5.6 through four providers and has one calendar reminder for the model's end of life. An engineer asks whether one date can really cover them all.

It cannot, because lifecycle dates depend on the platform:

- Microsoft Foundry follows the Claude API lifecycle schedule.
- Claude Platform on AWS follows Anthropic's first-party model lifecycle.
- Amazon Bedrock sets its own lifecycle dates.
- Claude Models on Google Cloud (Google managed) sets its own lifecycle dates.

Anthropic's commitment for Claude Sonnet 5.6, retirement not sooner than December 21, 2027, can anchor the entries for Foundry and Claude Platform on AWS. The engineer adds separate entries for Bedrock and the Google-managed offering, filled in from those providers' own schedules.